OpenLens, the Claude marketplace plugin for measuring a brand's visibility in AI-generated answers, lists tools for adding and removing items. Four of them add: `add_competitors`, `add_prompt_attributes`, `add_prompts`, and `add_topics`. Four more delete: `delete_competitors`, `delete_project`, `delete_prompts`, and `delete_topics`. One further tool, `archive_prompt_attributes`, uses the verb archive instead of delete for prompt attributes.